**Q: I keep correcting Claude for the same habits, and I heard there's a plugin that can catch them without me hand-editing hook JSON. What is it?**

That is hookify, a plugin in Anthropic's GitHub repository anthropics/claude-plugins-official. Its purpose is to make it easy to create custom hooks, meaning checks that run at certain events, that prevent unwanted behaviors. You don't edit `hooks.json` files. You write simple markdown configuration files, and each one defines a pattern to watch for along with a message to show when that pattern matches. A rule can, for example, watch shell commands for `rm -rf` or watch file operations for `console.log(`. The plugin's README says no coding is required, since you can just describe the behavior.